**Changing the contact email for a listed plugin**

*The person whose address we used when submitting our plugin to the Claude directory has moved to another team. Do I need to push a commit to change it? And what else can I adjust without touching the code?*

No commit is needed. Open the plugin in the Claude directory developer portal at claude.ai/directory/manage and go to its **Settings** tab. Three things are editable there: your contact email, which surfaces the plugin is listed on, and your answer on whether the plugin collects or transmits user data. The listing's name and short description work differently, since they come from `plugin.json` and the README of the live version and change by publishing a new version.